Where does the value for `--session-id` come from in the `ant` CLI's `ant beta:sessions:events` commands? It is the `id` field returned when a Claude Managed Agents session is started:

```json
{
  "id": "session_01JZCh78XvmxJjiXVy3oSi7K",
  "status": "running"
  /* ... */
}
```

Producing that output means naming an existing agent and environment and adding a title, which is what `ant beta:sessions create` accepts through `--agent`, `--environment-id` and `--title`:

```bash
ant beta:sessions create \
  --agent agent_011CYm1BLqPXpQRk5khsSXrs \
  --environment-id env_01595EKxaaTTGwwY3kyXdtbs \
  --title "Summarization task"
```